Okta administrator Priyesh gets a request: let Okta vouch for employees to a ticketing MCP server, so that nobody in Claude Desktop on 3P has to press Connect. A colleague has already set `oauth.enterpriseManaged` to `true` in the `managedMcpServers` entry. Priyesh needs to check what remains on the sign-in side.

First, the sign-in to the app itself must take one of two forms:

- `inferenceIdpOidc` with `bearerTokenType` set to `access_token`
- `bootstrapOidc` with a `clientId` whose ID tokens the organization's gateway never gets

Its `scopes` need `openid`, `profile`, `email` and `offline_access`.

Second, the identity provider must let that client connect to the service. In Okta, Priyesh makes the client an AI agent with `Client ID only`.

The entry itself needs `clientId`, one `authorizationServer` and an API `scope` from the connector's service. Whenever the provider cannot confirm a person, that person presses Connect.